**Glossary: terms for project and project tag reports in the Usage and Cost Analytics API**

*Project and project tag reporting.* A beta capability of the Usage and Cost Analytics API on Claude Platform, used with the beta header `analytics-usage-cost-2026-08-24`. The usage endpoint and the cost endpoint accept the same four project parameters defined here.

*Group by project.* The entry `group_by[]=claude_project_id`. The report comes back with a separate row for every project.

*Project filter.* One or more entries of the form `claude_project_ids[]=claude_proj_...`. The report covers only the projects listed. A convenient place to get an ID is the `claude_project_id` field of an earlier report row.

*Upgraded project.* A project that has more than one ID. A project filter for it needs a separate entry for each ID.

*Group by project tag.* A project tag is a key with a value, such as `department` and `Sales`. The entry `group_by[]=tags.claude_project[department]` returns a row for every value of that key. After the equals sign comes `tags.`, with a dot.

*Project tag filter.* The entry `tags[claude_project][department][]=Sales`, which keeps only usage that has that value. It opens with `tags[`, with a bracket. In both tag forms you supply your own key, and `claude_project` stays as written. The filter's keys and values travel in the URL and can therefore appear in request logs. The SDK and the `ant` CLI put the same forms in the URL.

*Grouping limits.* Caps on range length and tag count for requests that group by project, by project tag, or by both. A request that only filters by project or project tag is outside them. Breaking one returns a `400` error. Reports that include chat and session tags have their own limits on grouping by `tags.claude_apps`.